**Q: When does Claude ask about student data for a differentiated math lesson? Before building the tiers or after?**

After. The math reference for the `k12-lesson-differentiation` skill (anthropics/k12-teacher-skills on GitHub) tells Claude to deliver the tiered plan first and then ask its formative-assessment (FA) follow-up question:

> "Do you have any exit ticket results, diagnostic scores, or notes on where students got stuck — for example, whether they understood the concept but lost the procedure, or seemed confused about what the concept means?"

The question invites three kinds of evidence: exit ticket results, diagnostic scores and the teacher's notes. Its example separates students who grasped the idea but lost the procedure from students confused about what the concept means.